Patient-care and coverage decisions should not rest on the Claude for Healthcare plugin without qualified human review. Its README labels everything in it experimental and offers it as-is for evaluation against test or sandbox systems, with no validation for clinical use and no status as a medical device. Those warnings cover each part of the plugin, including the bundled ICD-10 Codes connector and the skill that gets its lookup tools from that connector out of the box, the ICD-10-CM Coding Skill.